**Q: I'd like to log who asked for a spend limit increase and who granted it. How are people represented in the Claude API's approval response?**

In the Approve Spend Limit Increase Request response, `actor` is who submitted the request and `resolved_by` is who approved or denied it. A user in either field is an object with `"type": "user_actor"`:

```json
{
  "deleted": true,
  "email_address": "email_address",
  "name": "name",
  "type": "user_actor",
  "user_id": "user_01WxYzAbCdEfGhJkMnPqRsTu"
}
```

The `user_id` has the form `user_...`. Both `name` and `email_address` are null when the underlying account is unavailable or has been deleted, and `deleted` is true only for deleted accounts. Don't assume `resolved_by` is always a user: it can also be a scoped Admin API key acting on behalf of the organization, or `null`.